# Support reply: "The stream names a model I didn't request"

**The question.** "My Python app requests `claude-sonnet-5-6` with `fallbacks="default"` and the beta `server-side-fallback-2026-07-01`. Sometimes `message_start` shows a different model. Other times it shows the requested one, and a `fallback` block turns up later. Which model do I report?"

**The reply.** Both patterns are expected with server-side fallback, the beta feature that retries a refused request on another model.

A different name in `message_start` has two documented causes. Either the refusal came before any output was produced, or sticky routing is in effect. In both cases the first event already carries the fallback model's name.

The later `fallback` block is a handover partway through. The second model took over after some text had arrived, so that response contains text from more than one model. If your app labels or logs authorship, use the block as the boundary between them.

Report the model at the end of the stream, once every update has been applied:

```python
model = None
for event in stream:
    match event.type:
        case "message_start":
            model = event.message.model
        case "content_block_start":
            if event.content_block.type == "fallback":
                model = event.content_block.to.model
        case "content_block_delta":
            delta = event.delta
            if delta.type == "text_delta":
                print(delta.text, end="", flush=True)
        case "message_delta":
            print(f"\n{model} {event.delta.stop_reason}")
```

The `text_delta` branch keeps the live display running across the handover. The `message_delta` branch prints the tracked model together with the stop reason. When that reason is `refusal`, credit no model, because none answered, and discard the text.